Before routing Claude traffic for someone who has neither Enterprise Frontier Safeguards (EFS) nor zero data retention (ZDR), or who is ineligible for EFS, a platform should check whether Access Transparency is on, either organization-wide or for the workspace without EFS. If it is, refusals from Anthropic are possible since the customer's profile lacks approval, and the platform should first get guidance from its Anthropic account team. The standard setup for such a customer sends each request through the workspace without EFS, carrying the ID of a user profile that exists but isn't marked.